`DELETE /v1/sessions/$SESSION_ID` deletes a session in Claude Managed Agents, which is a beta feature of Claude Platform. In cURL, `-X DELETE` sets the method, the session ID goes in the URL path, and the request sends no body. The common Managed Agents headers accompany it, including the beta header `anthropic-beta: managed-agents-2026-04-01`.

```bash
curl -X DELETE https://api.anthropic.com/v1/sessions/$SESSION_ID \
  -H "Content-Type: application/json" \
  -H "x-api-key: $ANTHROPIC_API_KEY" \
  -H "anthropic-version: 2026-10-21" \
  -H "anthropic-beta: managed-agents-2026-04-01"
```